**Skipping the settings file when the input does not concern the script**

If a Claude Code plugin script only cares about `Write` operations, it has no reason to open its settings file for other tools. It can capture stdin with `input=$(cat)`, pull out the tool name with `jq -r '.tool_name'`, and run `exit 0` when the name is not `Write`. None of that touches a file. The check for `.claude/my-plugin.local.md` and the parsing come afterwards, only on the relevant path. Plugin-dev's plugin-settings parsing guide calls this performance pattern lazy loading.